Setup for Linked billing (beta on the Claude API) ends with four things attached to the product's OAuth app in the Claude Console: a client ID, client authentication, an operator service account, and a default workspace. One decision accompanies them, namely whether the app gets refresh tokens. Linked billing is the feature that has customers pay for the product's Claude usage through their own Claude organization.